Support for per-message effort, the Claude API beta `mid-conversation-output-config-2026-07-01`, covers Claude Fable 5.2, Claude Mythos 5.2, Claude Fable 5.1, Claude Mythos 5.1, Claude Opus 5, Claude Opus 5.6, Claude Opus 5.5, Claude Sonnet 5.6, Claude Sonnet 5.5, and Claude Haiku 5.5 with thinking on. The feature sets effort for later turns through a system message with empty content:

```json
{"role": "system", "content": [], "output_config": {"effort": ...}}
```

Whether a given deployment can use it also depends on the platform that serves the model.